Setting a project tag through the Admin API (Claude Enterprise, beta) follows a fixed order:

1. Look up the tag key, the category such as `cost_code`.
2. Add your value to the key's list if the key needs it there.
3. Find the claude.ai project's ID.
4. Set the tag on the project.

Reports then count the project's usage under that value.